# When optional isn't optional: three scheduling tool inputs

The TypeScript Agent SDK describes the input of each Claude Code tool with a type. For some scheduling tools the `?` marker tells only part of the story, because a field's necessity depends on another field.

`CronListInput` is the simple case: `type CronListInput = {}`. The `CronList` tool needs no arguments to list cron jobs, both the session-only ones from the current session and the durable ones held in `.claude/scheduled_tasks.json`.

`ScheduleWakeupInput`, for the tool that fires a prompt once after a delay, has five fields: the number `delaySeconds`, the strings `reason` and `prompt`, and the booleans `noop` and `stop`. The first three are mandatory except when `stop` is `true`.

`RemoteTriggerInput`, for the tool that manages cloud scheduled tasks, turns on `action`. Its eight values are `"list"`, `"get"`, `"create"`, `"update"`, `"run"`, `"create_webhook_trigger"`, `"list_runs"` and `"get_run_log"`. Four of them need `trigger_id` and three need `body`; `run` accepts a `body` without requiring one.

A small checker makes the rules explicit:

```typescript
function missingWakeupFields(input: Record<string, unknown>): string[] {
  if (input.stop === true) return [];
  return ["delaySeconds", "reason", "prompt"].filter((f) => input[f] === undefined);
}

function missingTriggerFields(input: { action: string; trigger_id?: string; body?: object }): string[] {
  const missing: string[] = [];
  if (["get", "update", "run", "list_runs"].includes(input.action) && !input.trigger_id) {
    missing.push("trigger_id");
  }
  if (["create", "update", "create_webhook_trigger"].includes(input.action) && !input.body) {
    missing.push("body");
  }
  return missing;
}
```

Only `update` shows up in both lists, so it is the one action that needs `trigger_id` and `body` together.